**Q: Checking my understanding of Anthropic's CLAUDE.md Management Plugin: if a session shows me that CLAUDE.md was missing some context, I should run /revise-claude-md once I'm wrapping up. Is that correct?**

That is correct. The `/revise-claude-md` command in the CLAUDE.md Management Plugin captures learnings from the current session into CLAUDE.md. Its trigger is the end of a session, and the time to use it is when that session revealed missing context. You run it like this:

```
/revise-claude-md
```

The plugin, part of Anthropic's `claude-plugins-official` repository, treats codebase changes as a separate case. For periodic maintenance, it provides the `claude-md-improver` skill, which audits CLAUDE.md files against the current state of the codebase.